When a contract-comparison tool on Opus 5.5 nears its size limit, it goes back and shortens the PDFs and search outputs from early turns. Right after each shortening, the model's earlier reasoning disappears.

Opus 5.5 has preserved thinking on the Claude API: a `thinking` block is valid only while the messages before it match what produced it. Trimming old content on the client breaks that match. Tool results, documents and images should be sized at ingestion, before the first request that carries them: truncate the output, downscale the image, count the tokens. After that they are never touched.

For space needed later, use server-side context editing (tool-result clearing, thinking clearing) or server-side compaction. The check compares the conversation as the client sent it, so these server-side reductions do not count as edits.